Which Claude Fable and Mythos model IDs belong in a config allowlist? A platform engineer at an audiobook publisher faces the question because her chapter-indexing job refuses any model that cannot return JSON in a prescribed shape, and colleagues keep requesting models from those two families.

The job depends on structured outputs, the Claude Platform feature that makes Claude's response follow a JSON schema sent with the request. Three Fable models support it: `claude-fable-5-2`, `claude-fable-5-1`, and `claude-fable-5`. Four Mythos models do as well: `claude-mythos-5-2`, `claude-mythos-5-1`, `claude-mythos-5`, and `claude-mythos-preview`.

All seven can go on the allowlist. In the Anthropic Python SDK, the job supplies one of these IDs as `model` in `client.messages.parse`, passes its Pydantic `BaseModel` class for chapter entries as `output_format`, and reads the parsed result from `response.parsed_output`.